Soil type matters most to a garden design app, and its developer wants the fast model to hand a short note such as "heavy clay, north-facing" to the stronger model it consults. Every logged call shows empty arguments, though.

That is how the advisor tool works on the Messages API (beta, header `advisor-tool-2026-03-01`). The executor (the fast model) calls the advisor (the stronger model) with a block like this:

```json
{"type": "server_tool_use", "id": "srvtoolu_abc123", "name": "advisor", "input": {}}
```

`input` is always `{}`, so nothing can travel to the advisor through it. The executor only signals timing, and the server assembles the advisor's view from the transcript: the system prompt, tool definitions, earlier turns, tool results and the executor's text so far in the turn. The soil details therefore belong in the system prompt or user message. Details appearing only in the executor's thinking might not reach the advisor.